During a review, an architect at a software consultancy asks a colleague to justify the project format chosen for a client's Windows meeting app. She wants the actual arguments before she signs off.

The zoom-meeting-sdk-windows skill, in the Zoom plugin of Anthropic's knowledge-work-plugins repository, gives five reasons for preferring a native Visual Studio `.sln` + `.vcxproj` (solution and project files) over CMake in Zoom Meeting SDK for Windows projects:

- The format is more standard and familiar for Windows C++ developers.
- A double-click on the `.sln` opens the project in Visual Studio immediately.
- Include directories, library directories and preprocessor defines are easier to see and edit in the Property Pages UI.
- No extra CMake tooling or configuration step is required.
- It is friendlier and easier for developers to understand and maintain.

These are the skill's own preferences, which it attributes to real project experience.